**How to give a Managed Agents session a local file (Java SDK)**

Claude Managed Agents, reached through `client.beta()` in the Anthropic Java SDK, handles input files in two steps. The file is uploaded once and receives an ID, and that ID is then attached to a session as a *resource*.

1. Upload the file by passing a `java.nio.file.Path` to `FileUploadParams` (package `com.anthropic.models.beta.files`). Keep `file.id()`, because the mount refers to it.

```java
var file = client.beta().files().upload(FileUploadParams.builder()
    .file(Path.of("data.csv"))
    .build());
System.out.println("File ID: " + file.id());
```

2. If the session does not exist yet, mount the file at creation. `BetaManagedAgentsFileResourceParams`, from `com.anthropic.models.beta.sessions`, carries the file ID and a mount path, and `addResource` places it on the session builder. Here `agent` and `environment` were created earlier.

```java
var session = client.beta().sessions().create(SessionCreateParams.builder()
    .agent(agent.id())
    .environmentId(environment.id())
    .asyncTools(BetaManagedAgentsSessionAsyncToolsEnabledParams.builder().build())
    .addResource(BetaManagedAgentsFileResourceParams.builder()
        .fileId(file.id())
        .mountPath("/data.csv")
        .build())
    .build());
```

3. If the session is already open, attach the file through the session's resources endpoint instead. The same file-resource class is wrapped in `ResourceAddParams` from `com.anthropic.models.beta.sessions.resources`.

```java
var resource = client.beta().sessions().resources().add(session.id(), ResourceAddParams.builder()
    .betaManagedAgentsFileResourceParams(BetaManagedAgentsFileResourceParams.builder()
        .fileId(file.id())
        .build())
    .build());
System.out.println(resource.id()); // "sesrsc_01ABC..."
```

The `add` call returns a resource with an identifier of its own. It begins with `sesrsc_`, is read with `resource.id()`, and names the attachment to the session, while `file.id()` names the uploaded file.